Running `claude --resume` in the Claude Code CLI will not bring back a session that was deleted in Claude Desktop's Code tab. The transcript and related files for that session are erased from the computer at the time of deletion. A developer who may want to resume a session later should therefore not delete it. This behavior dates from Claude Desktop v2.9939.2, released on 2026-09-24.